The supported models for memory stores, the Claude Managed Agents beta feature that preserves information across sessions, are grouped here by family:

- Fable: `claude-fable-5-2`, `claude-fable-5-1`, `claude-fable-5`
- Mythos: `claude-mythos-5-2`, `claude-mythos-5-1`, `claude-mythos-5`, `claude-mythos-preview`
- Opus: `claude-opus-5-6`, `claude-opus-5-5`, `claude-opus-5`, `claude-opus-4-8`, `claude-opus-4-7`, `claude-opus-4-6`, `claude-opus-4-5-20251101`
- Sonnet: `claude-sonnet-5-6`, `claude-sonnet-5-5`, `claude-sonnet-5`, `claude-sonnet-4-6`
- Haiku: `claude-haiku-5-5`, `claude-haiku-4-5-20251001`

The list contains twenty model IDs in total.